`id` is a read-only string attribute of the `anthropic_beta_bedrock_memory_store` resource in the Anthropic Terraform provider. It holds the unique ID of the Amazon Bedrock memory store, a named container for agent memories, and has the form `memstore_...`. This is the value to use when attaching the store to a session. Being read-only, it is not set in the configuration.